`--system-prompt` and `--append-system-prompt` are Claude Code command-line flags that each have a text form and a `-file` form. Version 2.1.283 (September 25, 2026) changed them to accept both forms together. When both are given, the file's text comes first. In this example, the contents of `rules.txt` precede the inline sentence:

```bash
claude --append-system-prompt-file rules.txt --append-system-prompt "Keep answers short."
```